When a hiring team meets a candidate on-site or in a panel, Anthropic's HR plugin names structured evaluation as the key action and labels that stage Interview. Once the team turns to making its decision, the key action becomes calibrating feedback, and the stage is labeled Debrief. The skill that sets out these two stages is `recruiting-pipeline`, found in the human-resources plugin of the anthropics/knowledge-work-plugins GitHub repository.